`spiffe://<trust-domain>/<node-group>/workload/<identifier>` is the default template that an Idira Secure Workload Access (SWA) node group uses for SPIFFE IDs on Unix hosts. Fill in its three placeholders to get the ID for a Claude federation rule. The standard Workload Identity Federation (WIF) setup for the Claude API has exceptions: SPIFFE IDs built from a custom template, or that include a pod or container name, are special cases to review before you begin.